**Runtime capabilities in Claude Code artifacts**

Runtime capabilities are abilities that a publish declares for an artifact's page, such as connector calls or file downloads. An artifact is a live, interactive page that Claude Code publishes to claude.ai. When a publish declares such capabilities, Claude Code asks for your approval before that publish goes out. The rule applies outside `bypassPermissions` mode, and in auto mode the classifier reviews the publish instead of you.